The network-only recipe in the Anthropic Sandbox Runtime (srt) README applies to macOS. It pairs a top-level `"default": "allow"` with `network.default` set to `"deny"` and names the reachable hosts in `allowedDomains`, which in the example holds only `github.com`. Individual paths can still be shielded from writes through `filesystem.denyWrite`; the example lists `~/.aws` there.

```json
{
  "default": "allow",
  "network": {
    "default": "deny",
    "allowedDomains": ["github.com"],
    "deniedDomains": []
  },
  "filesystem": { "denyRead": [], "allowWrite": [], "denyWrite": ["~/.aws"] }
}
```

The README warns that `"allow"` stops a command from reaching other hosts, not from writing a file that later runs outside the sandbox, such as a shell startup file.